Reading a draft 8D problem report before it goes to a customer, a plant manager notices that two of the eight parts have field headings but no text. She asks whether Claude forgot them.

The gaps are deliberate. The root-cause-capa skill in Anthropic's Claude for Manufacturing plugin tells Claude to leave D6 (Implement and verify) and D8 (Close and recognize) as structured placeholders with the fields laid out. They are never pre-filled, and they never hold plausible text that a reviewer might skim past and accept.

Both disciplines require things that have not happened yet when the draft is written. D6 needs a real-world outcome, namely proof that the corrective action worked. D8 needs human sign-off, a person signing their name. Her team fills in those fields once the result and the signature exist.